A developer who wants Zoom meetings embedded in a React Native app for iOS or Android faces several jobs: authenticating with a JWT, building join and start flows, setting up each platform, and troubleshooting the native bridge. The package involved is `@zoom/meetingsdk-react-native`. Guidance for Claude on all of these jobs is gathered in the skill named `zoom-meeting-sdk-react-native`, one part of the partner-built Zoom plugin in the anthropics/knowledge-work-plugins repository that Anthropic hosts on GitHub.